**Steadybit connector: tool annotations**

The Steadybit connector labels its tools by their effect. Read-only tools are annotated as read-only, and starting a chaos experiment is marked destructive. The connector's listing in the Claude marketplace gives the consequence: "starting an experiment is marked destructive, so Claude asks before injecting a fault." Steadybit itself is a reliability and chaos engineering platform.